**We already have a plugin live in our Claude organization's library. If the author ships an updated version, my understanding is that it's still subject to whatever publishing rule our owners picked. Is that right?**

That's right. New versions of a skill or plugin already published to a Claude organization's library go through the same publishing setting as any other publish. Owners choose that setting in admin settings on claude.ai, and it is one of Open, Requires review, or Off. If your owners chose Requires review, for example, the updated version goes through review as well, and being published once does not exempt the plugin's later versions.